The users of an inventory-analysis chat tool are technical people who like to see each shell command and decide whether it should go ahead. The developer had considered asking the agent to type "may I proceed?" before every step, but he would prefer real buttons.

A working example exists in the assistant-ui quickstart for Claude Managed Agents (beta). In that app, each bash command renders an inline Allow/Deny gate before it runs, so the user makes the choice inside the conversation. The app is a spreadsheet analyst built from assistant-ui primitives. A managed session, which is a running agent instance, runs the agent loop server-side and executes tools in a sandbox, while the front end renders its events.

He can find the complete application in the `anthropics/claude-quickstarts` GitHub repository under `managed-agents/assistant-ui` and use its gate as his model.